A freelance web developer wonders whether she always has to type Claude Code's built-in commands herself, or whether the model can run one while it works on her request. She also keeps typing the wrong word when she wants to step back.

Claude Code 2.1.108 changed both things. From that version, the model can discover and invoke built-in slash commands, the commands that begin with `/`, by way of the Skill tool. The commands named as examples are `/init`, `/review` and `/security-review`. The model in her session can therefore find and call these, where otherwise she would enter them at the prompt.

For her second habit, 2.1.108 made `/undo` an alias for `/rewind`. An alias is a second name for the same command, so typing `/undo` does exactly what `/rewind` does.